**Migrating accounts on a domain verified mid-claim**

Suppose a Claude Enterprise admin verifies a second company domain ten days into a running claim. People with personal Claude accounts on that second domain receive no notice and aren't migrated, because domain claiming fixes a claim's coverage to the domains verified when it began. A parallel claim isn't possible either, as just one may run at once. After the first 30-day window closes, the admin reviews the second domain's accounts and starts a new domain claim, which brings a separate 30-day window along with email and in-product notifications.